**Does US-only inference cost extra on Claude Platform on AWS?**

Yes, a 1.1x pricing multiplier applies. An inference geography determines where the model's inference can run, and Claude Platform on AWS supports two of them. With US, inference stays within US data centers and is priced at 1.1 times the standard rate. With Global, inference can route to any Anthropic-operated data center worldwide, and you pay standard pricing with no multiplier. You choose between them with the `inference_geo` request parameter, supported on Claude 4.6 and later models, or with a default configured on the workspace.